**Uses of the Ahrefs plugin**

The Ahrefs plugin, according to its listing in the Claude marketplace, has four named uses: discovering keyword opportunities, comparing competitor performance, auditing link profiles and measuring share of voice in LLM responses. LLM means large language model, so the last of these uses applies to responses produced by AI models.